**Moving to a hosted browser? Recheck your file confinement**

An agent that ran its browser beside the SDK process and now uses a hosted one loses a protection. The path checks that Anthropic ships for Claude's browser toolset (beta) happen on the SDK process's own filesystem, so a browser that doesn't share it isn't covered and needs another arrangement. When browser and SDK do share a filesystem, the class to import depends on the language. TypeScript code takes it from the Node toolsets helper:

```typescript
import { BetaNodeFilePolicy } from "@anthropic-ai/sdk/helpers/beta/toolsets/node";
```

Python code takes it from the browser tools module:

```python
from anthropic.tools.browser import BetaLocalFilePolicy
```